One setup runbook for every client is what a consultant building inventory-forecasting assistants would like, but her clients reach Claude in different ways. For keeping workspace data in each client's own bucket, the feature is customer-owned storage under Enterprise Frontier Safeguards (EFS, in beta). It covers three platforms: Claude Platform, Claude Platform on AWS, and Claude Models on Google Cloud (Anthropic managed). Her runbook needs a branch per platform, because what must go into the bucket varies. Sealed Safety Data (encrypted prompts, responses, and model reasoning) needs the customer's bucket on all three. Transcripts, which are readable copies of a prompt and response, and Safety Cases, which the customer's team reviews, may go there optionally on Claude Platform. The other two platforms require the bucket for them.